`DlpWebhookDisallowedAddressError` appears in the **Recent errors** list of Claude Enterprise Inference hooks when the host in your AI security server's endpoint URL is a private or internal IP address, an IPv6 address, or `localhost`. Except in shadow mode, it counts toward the circuit breaker, which stops enforcement after sustained failures. The error concerns the host as written in the URL. A hostname that resolves to one of those addresses is reported as `DlpWebhookTransportError`.